Rafael's insurance-software company reaches Claude through a cloud platform instead of directly. He plans to accept the Platform Zero Data Retention terms on Monday and move eligible customers' traffic on Tuesday, so that the company can offer zero data retention (ZDR) on Covered Models.

Cloud platform users have two extra checkpoints. Rafael should contact his Anthropic account team before he accepts the terms, and he should wait for them to confirm that ZDR is on before he moves eligible traffic. Tuesday's migration depends on that confirmation.

How he then separates the traffic depends on which platform he uses, since Amazon Bedrock, Claude Platform on AWS, Claude Models on Google Cloud and Microsoft Foundry aren't all handled alike. This setup applies to Legacy ZDR, not Enterprise Frontier Safeguards (EFS).